**Is there a translation plugin for Claude where real people check the output?**

Yes. LILT is listed in the Claude marketplace as a plugin, and its tagline there reads "High-quality translation with human verification." You can add it to Claude from its listing page at claude.com/marketplace/plugins/lilt, which has an "Add to Claude" button. Human verification is one of two routes that LILT's listing describes for getting content translated; the other is translation by customized AI. If you want the human-checked option specifically, the LILT plugin includes a tool named `translate_files_with_verification` among the five tools it provides.